To avoid counting midnight twice, a developer at a car-rental company ends each weekly Claude usage query at `23:59:59` on Sunday and starts the next one at `00:00:00` on Monday.

The Usage and Cost Analytics API (beta) makes that trick unnecessary. `starting_at` is inclusive and `ending_at` is exclusive, so consecutive ranges can share one boundary with no overlap: one week's `ending_at` is the next week's `starting_at`. The trick also loses data, because with no `time_bucket_width` both ends are rounded down to the hour, turning `23:59:59` into `23:00:00`.

Timestamps are RFC 3339 with a UTC offset, such as `2026-09-01T00:00:00Z`. In the Python SDK, this call covers September 7 through the end of September 13:

```python
client = anthropic.Anthropic()

rows = client.beta.organization.analytics.usage.list(
    starting_at="2026-09-07T00:00:00Z",
    ending_at="2026-09-14T00:00:00Z",
)
```